A general manager knows the plant has sold a certain housing several times, and he wants to see those orders while a new quote is stuck on a margin rate that nobody has entered. The quote-build skill in the Claude for Manufacturing plugin does let him see them, within limits. While a required rate is unset, prior sales are listed as history, one order per line. They are never extended by the requested quantity, so an old price is not multiplied out into a total for the new job, and they are never headed "unit price." The skill regards a past sell price times the quantity as a price reached by a side door, which becomes the quoted number once it is on the page.